In a wedding-planning service, a small router picks the opt-in header for each raw HTTP request by a simple rule: anything involving the agent's stored memory gets the memory value, and everything else gets the general one. The developer is unsure where "connect this memory to this run" falls.

The service uses Claude Managed Agents, which is in beta. A session is one run that references a persisted agent, and attaching a memory store to a session is a session call. It is not a memory store call, so it still sends:

```
anthropic-beta: managed-agents-2026-04-01
```

The router should therefore decide by endpoint. Memory store endpoints take `agent-memory-2026-07-22` alone, because adding `managed-agents-2026-04-01` to a memory store request returns a 400. The Anthropic SDK makes the same split automatically: `managed-agents-2026-04-01` on `client.beta.sessions.*` and `agent-memory-2026-07-22` on `client.beta.memory_stores.*`.